A salesperson who expects Claude to ask before it changes a CRM record or saves an email draft should look in two places. For connector actions in general, the permission setting determines whether Claude requests approval. For anything running on a schedule, a separate approval mode applies, and a freshly created scheduled task might be configured to act with no prompt. Opening each new scheduled task to review that mode shows which behavior it will have.